A developer at an education nonprofit finds a set of lesson-adapting instructions on GitHub and considers building on them. Before going further, he wants to know who owns the text and under what terms it is offered.

The file he found is the `k12-lesson-differentiation` skill in Anthropic's repository anthropics/k12-teacher-skills. The header of its SKILL.md carries a license field:

```yaml
license: "Copyright 2026 Anthropic, PBC · Copyright 2026 Learning Commons · SPDX-License-Identifier: Apache-2.0. Complete terms in LICENSE and NOTICE."
```

Two organizations hold copyright, both dated 2026: Anthropic, PBC and Learning Commons. The license is Apache-2.0. The repository's README says that, where noted, its materials were co-developed between Anthropic and Learning Commons. For the complete terms, the field points him to LICENSE and NOTICE.